Visitors to a science museum's website can type a question about an exhibit and get an answer from Claude. To keep the API key out of sight, the developer split it into three strings in the page's JavaScript and joins them at run time. The key is still in the page's code, and anyone who uses a webpage can read a credential there.

Credentials for the Claude API belong on your own back end, away from code that runs in users' browsers. The typical design has two hops. The museum's page sends the visitor's question to the museum's back end, and the back end, which holds the credential, calls the Claude API.

That back end can authenticate with a Developer API key if the server has no identity provider, or with Workload Identity Federation if it has one.